Mei is finishing a pull request, and her reviewer always asks the same thing: how was this checked? She spent the afternoon running browser tests with Claude and would like that written up.

Within the Kane CLI Agent Tests plugin from the Claude marketplace, the `kane-pr-evidence` skill does this job. It has two conditions. The user must ask what was tested, or ask for the testing section of a pull request description, and tests must actually have been run in that same session. When both hold, the skill writes a short Tested section that includes the acceptance criteria. Mei meets both, since her test runs happened in the current session. Had she opened a fresh session with no test runs in it, the skill would not apply.